Does the choice of model decide whether multi-tool responses work when Claude runs on a cloud partner's platform? On four platforms it does not, because all models have parallel tool use available through the Messages API. Those platforms are Microsoft Foundry, Amazon Bedrock (bedrock-runtime), Amazon Bedrock, and the Google-managed variant of Claude Models on Google Cloud, named Claude Models on Google Cloud (Google managed).